Customers of a car-rental company upload full-size damage photos, and the Claude API agent that sorts them resends its whole history at full price on every turn. The developer needs to know which fix comes first.

Prompt caching comes first, then input trimming: image resizing, plus tool search, which defers tool definitions marked `defer_loading`. Anthropic's 20-issue triage job on Claude Sonnet 5 cost, per run:

- $3.36 USD with caching off
- $0.57 USD with prompt caching alone
- $0.42 USD with caching and input trimming

The combined saving was 88% (87.5% from unrounded means), and trimming alone took 26% off the cached cost. On the long variant, measured August 19, 2026, trimming lowered the cached cost from $1.38 USD to $1.09 USD, or 21%. Caching produced the largest drop, so the developer should turn it on before resizing photos.